Priya runs IT operations at a logistics company on a Claude Enterprise plan. The sales team keeps asking her to let them build decks and dashboards in Claude. Before she tries to change anything, she wants to know whether her account is allowed to.

The controls she needs are the organization settings for Claude artifacts, which are the decks, docs, dashboards and similar items that users create in Claude. On Team and Enterprise plans, an Owner or Primary Owner can change these settings. Enterprise plans add one more route: a person in a custom role can change them if that role carries the appropriate admin permissions.

Priya is neither an Owner nor the Primary Owner, so she needs a custom role with those admin permissions. Without one, an Owner or the Primary Owner has to make the change in Organization settings > Artifacts.